# Worked example: tuning a structured output prompt with `/claude-api` in Claude Code

A developer has an application that asks Opus 5.6 (`claude-opus-5-6`) for structured output, meaning a response that should match a schema. Some responses cause problems, and she wants both a diagnosis and a measured improvement. She uses the `/claude-api` skill in Claude Code 2.1.359, released January 5, 2027.

**Audit first.** She runs:

```text
/claude-api prompt-audit
```

That release improved the audit to find schemas and missing retries that cause structured output problems on Opus 5.6 and Sonnet 5.6. She therefore reads its findings for two kinds of cause: the schema itself, and code that has no retry.

**Then measure.** She turns to `build-eval` and `/claude-api hillclimb`. Her evaluation has few test cases, and her instinct is to run them again and again. Version 2.1.359 improved both to suggest more test cases when repeat runs won't help. When that suggestion appears, she writes new cases instead of repeating the old ones.

**Read the gain with care.** The same change made `hillclimb` and `build-eval` warn that the reported gain may run high. She passes that warning on with the number when she reports the result to her team.

**Save the routine.** She writes these steps into a custom skill and opens the `/` menu to find it. The entry says that its frontmatter, the metadata at the top of the file, couldn't be read. Before 2.1.359, the `/` menu and `/help` only showed the first heading in this situation. She corrects the frontmatter and checks the menu again.